Kwame consults for three clients, and each has its own Google Cloud project. Claude Code answers his messages, but he wants to be certain that today's work runs through the right client's project, since Google Cloud bills the usage.

The `/status` command in Claude Code gives him that check. On Claude Models on Google Cloud (Google managed), four lines of its output matter:

- **API provider** shows Google Vertex AI, the label for Google Cloud's Agent Platform.
- **GCP project** shows the project ID.
- **Default region** shows the region.
- **Model** shows the resolved model.

Kwame compares the project ID on the GCP project line with the project that was prepared for this client, the one with the Agent Platform API turned on and Claude models enabled. If it names another project, `/setup-vertex` reopens the wizard where he can change it.